**Q: I've always assumed that one bad entry in our Claude Code managed settings file throws out the whole policy. Is that right?**

No. What matters is whether the file parses. `managed-settings.json` is the file through which an organization can deliver policy to Claude Code on a machine. When it is valid JSON and only one entry in it is invalid, the remainder of the policy stays in effect. Suppose the file sets `extraKnownMarketplaces` to register a plugin marketplace and `enabledPlugins` to install plugins from it, and some other entry is invalid. The valid settings still apply.

The harsher outcome belongs to a file that isn't valid JSON at all. In that case Claude Code refuses to start and prints an error naming the file.